**Isn't it wasteful to make a still in Nano Banana 2 before a Seedance video? It looks like paying twice.**

The QuickDesign skill (in the `quickdesign` plugin of anthropics/claude-plugins-community) argues the opposite. It uses Nano Banana 2 to compose the first frame before feeding that frame into Seedance R2V, the reference-to-video mode that builds a video from reference images. By the skill's figures, a Nano Banana 2 edit costs about 12 credits, while a Seedance render costs about 250–500 credits. The expensive mistake is chaining a wrong first frame into R2V, which the skill says wastes 50× the cost. Getting the composition right at the cheap image stage protects the much larger spend on the video.